**I just joined our controls team and saw "sox-testing" in Anthropic's finance plugin. When would I actually reach for it?**

The description of the sox-testing skill, part of the Finance & Accounting plugin in the anthropics/knowledge-work-plugins repository, names four situations. One is planning quarterly or annual SOX 404 testing. Another is pulling a sample for a control, with revenue, P2P (procure-to-pay), ITGC (IT general controls) and the financial close given as examples. The third is building a template for a testing workpaper, the document that records test procedures and results for a control. The last is evaluating a control deficiency and classifying it. Whatever it produces should be reviewed by qualified financial professionals before use in audit documentation.